**Our Bedrock service works today, and every deploy reinstalls dependencies from scratch. It calls Claude Opus 4.6 through an Anthropic SDK. Anything to lock down?**

Yes: the SDK version. Keep the Anthropic SDK on the version you already run, and pin it where you install it so that a later install can't upgrade it.

The latest SDK sends API version `2026-10-21` by default, including through Amazon Bedrock. Claude models numbered 4.6 or lower don't support that version on Bedrock, and such requests can return a 400 error. An unpinned reinstall could therefore break calls without any code change.

For a fresh setup, install the last major version before `2026-10-21`. In Python:

```bash
pip install -U "anthropic[bedrock]<2"
```

Rust is the exception, since its SDK has no release that old.